**Cross-session messaging is plain text only**

Cross-session messaging in Claude Code (v2.1.224 or later on macOS, Linux and WSL 2, v2.1.234 or later on native Windows) carries only plain text from one session to another. A message is a piece of text that one Claude writes to another, never the sender's conversation history or files. Agent teams, a separate Claude Code feature for messaging within a team, use structured protocol messages. Those structured messages stay within the team and are not sent across sessions.